The IDC Quanta connector brings IDC Quanta, the technology intelligence platform of IDC Research (IDC), into Claude. How to get started depends on the user's situation. IDC Quanta customers who use Claude can add the connector from within Claude. Others can contact IDC or book a demo.